A freelance developer wants to swap the base image of an agent's container and needs to know which language versions and processor type she must keep.

The Dockerfile of the archived riv2025-long-horizon-coding-agent-demo repository pins Python 3.12 in its base image. The `match` statement in `src/security.py` requires Python 3.10+, so anything older won't do. ARM64 is required because AWS Bedrock AgentCore runs on Graviton processors, and the Dockerfile detects the architecture when downloading AWS CLI v2. The onboarding guide's build command is:

```bash
docker build --platform linux/arm64 -t <ECR_URI>:latest .
```

An x86_64 image appears to push fine and then silently fails to start in production. Node.js is installed via apt as an old version from the Debian repos, and the `frontend-scaffold-template` uses features compatible with Node 18+.